The Exit Ticket closes a grades 3–5 science lesson in Anthropic's `k12-lesson-plan-creation` skill. It presents a new small phenomenon, not the one students investigated. Students apply the day's CCC/DCI (crosscutting concept and disciplinary core idea) in answer to the prompt "Use what you figured out today to explain why ___." Their responses are sorted into three groups: *Got it*, *Almost there* and *Needs re-teaching*.